A ski resort's operations engineer plans to scroll through team chat to work out which lift-status agents are on hold before a database restore. The server holds a better record.

On self-hosted Claude Managed Agents, an administrator makes this request before the restore and reads all of its pages:

```
GET /v1/agents?include_archived=true
```

Every agent whose `status.type` is `pausing` or `paused` goes on the list to pause again afterwards. On Kubernetes, the engineer repeats the read just before stopping the servers.

A server that is down doesn't excuse skipping this. The engineer starts the new release's servers, and only the servers, and reads the list from them. Reading it after the restore is the fallback for one case: those servers can't start.